**A strict validator that rejects real records**

A developer at an insurance brokerage imports Claude Enterprise file records into a case-tracking app. His validator requires every classification entry to have an identifier, a tenant, and a timestamp, and it rejects entries where the timestamp is missing.

The entries come from `purview_sensitivity_labels.labels` in the Compliance API, which reports Microsoft Purview sensitivity labels (MIP labels) in beta for Claude Enterprise organizations. Every entry has `label_id`, the label's GUID. The other fields, such as `entra_tenant_id`, `set_at`, and `has_protection`, can be `null` or absent. The validator should require only `label_id` and accept an entry like this one:

```json
{"label_id": "1e5447a7-0548-4856-b1af-4c253c3ad016", "set_at": null}
```

Anyone who can edit the file can change or remove these values before upload. The app should therefore present them as what the file contained at upload, and shouldn't describe them as verified.